**Safety testing results for Claude Opus 4.8: published somewhere? Need a link.**

Yes. The document you want is the Claude Opus 4.8 system card, which Anthropic hosts at https://www.anthropic.com/claude-opus-4-8-system-card. It covers two subjects: the safety evaluations for Claude Opus 4.8 and the deployment decisions made for that model.

The name is easy to mix up with "system prompt," which is a separate publication: the prompt Claude Opus 4.8 uses on claude.ai and the Claude apps. For evaluations, the system card is the right one. This card is about Claude Opus 4.8 (model ID `claude-opus-4-8` on the Claude API), so check that this is the version your application calls before citing it.